A fund administrator has a complaint about the TRES Finance plugin for Claude Code but cannot say whether it counts as a bug or a wish. He worries he must pick a label before he can explain. He does not have to. Step 2 (Understand the Feedback) of the plugin's `tres-request-skill-update` skill tells Claude to let the user describe the feedback in their own words first.

Only then is Claude to classify it into a category, based on what was said, and confirm the choice: "It sounds like this is a {category} — is that right?" If the feedback concerns a specific skill or a tool of the TRES MCP, Claude is to identify which one. If it is general or about the plugin overall, Claude is to note that.